**Links, please: where do I build a Claude ticket routing workflow, and where's more example code?**

Two places cover it. The Claude Console, at https://platform.claude.com/dashboard, is where you can start building and evaluating your ticket routing workflow. The classification recipe, at https://platform.claude.com/cookbook/capabilities-classification-guide, has more example code along with detailed guidance on evals, the tests that measure how well your classifier performs. That recipe also details how to use a vector database and similarity search to retrieve the most relevant examples for a given query, an approach worth reading about if your support requests are highly variable and enough examples won't fit in a single prompt.